The `keep` option of `clear_tool_uses_20250919` determines what is left after tool result clearing runs. This strategy is part of context editing, in beta on the Claude API. Its unit is tool uses, and it defaults to 3. The API works from the oldest tool interaction forward, so the pairs that remain are the most recent ones, each pair being a tool use and its result. To preserve five pairs, write the edit in Python as follows:

```python
edit = {
    "type": "clear_tool_uses_20250919",
    "keep": {"type": "tool_uses", "value": 5},
}
```